An equality check between the file ID passed into a new Claude Managed Agents session and the file ID read back from it comes out false, and that result is expected. With `uploaded` returned by `client.beta.files.upload({ file })` and `session` created with that file in `resources`, this TypeScript line shows it:

```ts
console.log(session.resources[0].file_id === uploaded.id) // false
```

Two files exist at that point. One is the original upload. The other was produced during session creation and is what actually gets mounted: the session-scoped copy.